Can effort be chosen for requests that run in a batch? In the Claude Message Batches API it can, and the setting travels in each request's own parameters. Anthropic's Python example, which sorts customer comments by sentiment with Claude Haiku 5.5, selects low effort. It does so by placing `output_config={"effort": "low"}` in the `MessageCreateParamsNonStreaming` of each `Request`.

```python
batch = client.messages.batches.create(requests=[
    Request(
        custom_id="classify-1",
        params=MessageCreateParamsNonStreaming(
            model="claude-haiku-5-5",
            max_tokens=1024,
            output_config={"effort": "low"},
            messages=[{"role": "user",
                       "content": "One-word sentiment: Terrible customer service, never again."}]
        )
    )
])
```